**Q: An entry with a colon in its name has appeared in my Claude Code slash menu, and I didn't write it. Did Claude Code rename my skills?**

No. That entry most likely comes from an MCP (Model Context Protocol) server. Claude Code 2.1.332, released November 25, 2026, added skills from MCP servers as a beta feature. They show in the `/` menu in the form `server:skill`, with the server's name before the colon and the skill's name after it. The release left other skills alone, so they kept the names they already had. Run `claude --version` to check whether your installed version is 2.1.332 or later.